**Q: I'm new here. Our team uses Claude through a cloud provider, and I'd love to summarize long chats without pausing them. Is that limited to Anthropic's own API?**

It isn't. The feature you want is background compaction, which requests a summary while the conversation continues on its full history. It is offered in beta through the Messages API, with the `compact-2026-09-04` beta, on these platforms:

- Claude API
- Amazon Bedrock
- Amazon Bedrock (bedrock-runtime)
- Claude Platform on AWS
- Claude Models on Google Cloud (Google managed)
- Microsoft Foundry, both hosted on Anthropic and hosted on Azure

Each platform has its own model list. Claude Opus 5.6, for example, is supported on Foundry hosted on Anthropic but is not listed for Foundry hosted on Azure.